# From a vague interest to a project plan: the structure of Skill 9

Skill 9, "Meta-Framework - Complete Problem Selection Workflow," belongs to the scientific-problem-selection skill in the Bio-Research plugin, published in Anthropic's knowledge-work-plugins repository on GitHub. It orchestrates eight other skills in a systematic, iterative way, integrates literature searches, and keeps the documentation coherent from ideation through execution planning.

The route begins with a vague idea or area of interest and is meant to end with a comprehensive, rigorous project ready to execute. Each skill leaves a document behind. Skill 1 yields a Problem Ideation Document, Skill 2 a Risk Assessment Matrix, Skill 3 an Impact Assessment Document and Skill 4 a Parameter Strategy Document. Skill 5 produces a Decision Tree Map and Skill 6 an Adversity Playbook. Skill 7, the Problem Inversion Analysis, is done only if needed. Skill 8 closes with an Integrated Project Plan plus Communication Materials.

Before any of these, Phase 1 (Preparation) collects three kinds of context. Background covers the research field, current position, lab expertise and resources, and timeline constraints. The starting point may be a vague interest, a specific problem, an obligation to build on existing work, or a completely fresh start. Goals may be a publication target, a degree requirement, a funding application, a startup foundation or career development.

Phase 2 (Ideation) runs Skill 1 over about 1 week. The user works through relevant "intuition pumps" (Skill 1's means of generating ideas), avoids common ideation traps and generates 2-3 project ideas. A preliminary literature search calibrates scope, and the most promising idea is selected. Three things come out of the phase: the 2-page Problem Ideation Document, a list of 10-15 key papers, and a preliminary assessment of novelty and feasibility.